**Q: Our tool catalog is big, but it hasn't changed in months and won't soon. Does that stability buy us anything on the Claude API?**

It makes you a good fit for prompt caching, which is the right choice when a list of tools is large but fixed. Because your tool definitions are stable, you can cache them once and reuse that cached prefix across thousands of requests, paying less for those tokens on subsequent requests.

Keep two points in mind. Writing to the cache carries a 25 percent markup over base input pricing, which pays back on the second request that hits the cache. Also, caching reduces cost only: the definitions still take up the same number of tokens in Claude's context window.